Preserved thinking can be traced through three Claude API requests that share one history. The feature decides which thinking blocks (resent reasoning from earlier turns) a model can use. Claude Fable 5.1 starts and has written thinking 1 and thinking 2. Claude Opus 5.5 comes next: it reads neither block, returns no error and adds thinking 3. Back on Claude Fable 5.1, all three earlier blocks are read, and thinking 4 is new.